A product manager named Tobias wants several viewpoints on each feature proposal his team drafts. At first he prompted a model three or four times by hand. Later he wrote a script that always requested the same three critiques, and it produced a pricing critique even for a proposal about keyboard shortcuts.

Both workarounds are the traditional approaches that the Claude Cookbook recipe on orchestrator-workers (December 19, 2024) sets out to replace: prompting manually several times, and hardcoded parallelization that generates the same variations regardless of context. The pattern addresses the case where multiple perspectives are needed and nobody can predict in advance which will be most valuable.

Tobias would hand each proposal to an orchestrator LLM, which determines the viewpoints worth having for that proposal and delegates each one to a worker LLM.